**Build the request first, then wrap it for the runner**

One way to keep the Go tool runner's configuration straight is to assemble it from the inside out. The API request for `claude-opus-5-6` is one value, and the runner's own setting is added around it:

```go
request := anthropic.BetaMessageNewParams{
    Model:     "claude-opus-5-6",
    MaxTokens: 16000,
    Messages:  messages, // []anthropic.BetaMessageParam
}
runnerParams := anthropic.BetaToolRunnerParams{
    BetaMessageNewParams: request,
    MaxIterations:        5,
}
```

`Model`, `MaxTokens` and `Messages` belong to the inner struct, while `MaxIterations` belongs to the outer one. In the Anthropic Go SDK (beta tool runner), that outer struct is `anthropic.BetaToolRunnerParams`.